**Q: I'm writing a paged Patient search in Python. What's a simple way to know whether there's another page after the one I'm returning?**

Fetch one more row than the client asked for. The Python example in the pagination reference of the fhir-developer skill (Anthropic's Claude for Healthcare plugin) does this, where `_count` is the requested page size and `_offset` is the starting index:

```python
results = db.query_patients(name=name, limit=_count + 1, offset=_offset)
has_more = len(results) > _count
results = results[:_count]  # Trim to requested count
```

The query uses `limit=_count + 1`. If the extra row comes back, `len(results) > _count` is true and `has_more` records that more FHIR search results exist. The slice `results[:_count]` then trims the list, so the client receives no more than the count it requested.